# Exercises: pricing a switch from Opus to Claude Fable 5.2

Use these USD rates per million tokens. Fast mode is the `speed: "fast"` option for Messages API requests, priced here on the Claude API.

| Model | Input | Output | Fast input | Fast output |
|---|---|---|---|---|
| Claude Opus 5.5 | $4 | $20 | $8 | $40 |
| Claude Fable 5.2 | $8 | $40 | $16 | $80 |

**1. A batch of reports uses 12 million uncached input tokens and 1.5 million output tokens. What does each model charge at standard speed?**
Claude Opus 5.5 charges $48 + $30 = $78. Claude Fable 5.2 charges $96 + $60 = $156.

**2. And in fast mode?**
The totals are $156 and $312. Claude Mythos 5.2 also offers fast mode in Messages API requests, and on the Claude API it matches Claude Fable 5.2's fast rates, so it would come to $312.

**3. What do 30 million prompt cache reads add at standard pricing?**
They add $6 on either model, at $0.20 per million. That rate applies to this pair; cache read prices differ by model.

**4. Does the baseline change for a team on Claude Opus 5.6?**
No. Claude Opus 5.6 shares Claude Opus 5.5's prices, rate limits and default effort, and its migration mostly follows the same steps with `claude-opus-5-6` as the replaced ID.

**5. Why might the real bill differ from these answers?**
They hold token counts fixed. A request with no `effort` value, the parameter governing thinking depth, runs at `high` on Claude Fable 5.2 against `medium` on Claude Opus 5.5. It succeeds, yet cost, latency and results shift. Set `effort` and re-run the effort sweep on your evals.